Why can an agent still retrieve a web page from a site that your network blocks for its self-hosted sandbox? In Claude Managed Agents (beta), the web tools don't run inside that sandbox. They run on Anthropic's servers, beyond your firewall. To narrow what they touch, give `web_fetch` a domain list with only the sites the agent needs, and give `web_search` a domain list with the sites you want results from.